The Anthropic Economic Index connector is an addition to Claude that Anthropic released so that anyone can ask Claude how AI is being used across occupations, tasks, and places. It is found in claude.ai. The data it reaches is the Anthropic Economic Index, which measures how AI is actually being used in the economy. Anthropic's changelog lists the connector under the product Claude and the feature Plugins.